**Q: I'm putting a Zoom app on a lobby kiosk that has no browser. What's the overall shape of the login?**

Use Zoom's Device Authorization Flow, the OAuth flow meant for devices such as smart TVs, kiosks and IoT hardware. The OAuth flows guide in the partner-built Zoom plugin, found in the anthropics/knowledge-work-plugins repository, implements it in three steps. First, the device requests a device code from Zoom. Second, it displays a short user code and a verification URL to the person standing in front of it. Third, it polls Zoom's token endpoint repeatedly until that person has authorized the app on a separate device, such as a phone or computer. Once authorization succeeds, the poll returns the tokens.